After an upgrade, a QA tester on a fitness-class app confirms that she can get into a live video session and is about to mark the ticket done. A colleague asks whether getting in is enough, and she needs to know how much of a session to exercise, and in what sequence.

The Zoom plugin, partner-built and kept in Anthropic's knowledge-work-plugins GitHub repository, answers this in the version-drift guide of its React Native Video SDK material. On an upgrade, the guide says to re-test the full lifecycle in this order:

```
init -> join -> media/helper calls -> leave -> cleanup
```

Joining is only the second of five stages, so her test still has to cover media and helper calls, leaving, and cleanup. This re-test is the third step of the guide's five-step upgrade checklist, which exists because the React Native wrapper, the native Video SDKs and the docs may drift independently.